**Briefing for legal teams: how reg-gap-analysis treats uncertainty and novelty**

*What it is.* The reg-gap-analysis skill belongs to the ai-governance-legal plugin, published in Anthropic's GitHub repository anthropics/claude-for-legal. It takes a new AI regulation or guidance document, diffs it against the organization's present AI governance posture, and returns gaps, priorities, and a remediation plan that names owners and deadlines.

*When it comes into play.* Two situations are intended: an AI regulation has moved, or the team has learned of one that it missed. A user can prompt it by pasting regulatory text or with phrases including "does [regulation] affect us", "new reg just dropped", "compliance check against [AI law or guidance]" and "gap analysis for EU AI Act".

*Ambiguity.* Where a regulation is truly ambiguous, Claude is instructed to say so and not to paper over the uncertainty. The skill's stated reason is that "legal teams need to know when they're on solid ground versus when they're making a judgment call."

*Citations and currency.* The instructions call for pinpoint references to the regulatory text. They also require a flag on any provision that is still subject to ongoing interpretation, delegated acts or pending rulemaking. Because AI regulation changes quickly, Claude is to verify that its material is current before advising.

*Novelty.* A law's arrival does not always bring new duties. According to the skill, certain AI laws largely carry over consumer protection, anti-discrimination or sectoral risk management principles to AI, while others create new obligations. The analysis concentrates on the change from what the company already does, not on the whole text of the law.